**Q: I've got a long agent conversation that I like, but I want to try a totally different approach without messing it up. Is there a way to duplicate it?**

Use `fork_session()` from the Python Agent SDK (`claude-agent-sdk`). It takes the transcript of an existing session and copies it into a brand-new session. You can then steer the copy wherever you want, and the original session is left exactly as it was.

```python
def fork_session(
    session_id: str,
    directory: str | None = None,
    up_to_message_id: str | None = None,
    title: str | None = None,
) -> ForkSessionResult
```

Only `session_id`, the UUID of the session to copy, is required. The call is synchronous and needs no `await`. If you don't supply `directory` (the project directory path), every project directory is searched for the session.